A wedding planner shares a Zoom board with the couple, the florist and the caterer. The florist has just been replaced, so she needs to see who is on the board, bring in the new florist, adjust the caterer's entry and take the old florist off.

Zoom Whiteboard for Claude manages a whiteboard's collaborators, the people sharing a board, with four tools:

```
get_collaborators_of_a_whiteboard
add_collaborators_for_a_whiteboard
update_a_whiteboard_collaborator
delete_a_whiteboard_collaborator
```

They map onto her tasks in order. The get tool returns the board's collaborators, the add tool brings the new florist in, the update tool changes the caterer's collaborator entry, and the delete tool removes the former florist. These tools act on the people attached to a whiteboard; removing the whiteboard itself is a separate tool, `delete_a_whiteboard`.